A Model Context Protocol (MCP) server may not support every notification type that a client lists in `subscriptions/listen`. Under specification version 2026-07-28, it shows this by leaving the unsupported types out of its acknowledgment. If a client asked for `toolsListChanged` and `promptsListChanged` and only `toolsListChanged` comes back, the server did not agree to prompt-list notifications. Clients SHOULD make this comparison and deal gracefully with whatever is unsupported. The accepted subset appears in the `notifications` field of `notifications/subscriptions/acknowledged`.